A 401 response or a signature error in a Zoom Meeting SDK app on Linux has three suspects. The claims in the signature produced by the backend may be wrong, there may be time skew (clocks that disagree), or the app credentials may not match. This diagnosis is one branch of the fast decision tree in the "Meeting SDK Linux 5-Minute Preflight Runbook", a file in the Zoom plugin of Anthropic's knowledge-work-plugins repository.